# Code review: a `browser_state` builder

This Python helper builds a `tool_result` for the Claude API's beta Messages endpoint. It attaches a `browser_state` block, which reports the caller's browser after a browser toolset member call: the open tabs, the active tab, and side effects such as opened tabs or download changes.

```python
def build_result(tool_use_id, new_tabs, failed):
    state = {
        "type": "browser_state",
        "tabs": new_tabs,
        "state_changes": [
            {"type": "tab_opened", "tab_id": t["tab_id"], "url": t["url"]}
            for t in new_tabs
        ],
    }
    return {"type": "tool_result", "tool_use_id": tool_use_id,
            "is_error": failed, "content": [state]}
```

**`tabs` holds only the new tabs.** The field is a complete inventory of every tab open after the call, not a delta. Pass all open tabs, up to 100 entries. An empty list is acceptable, but a non-empty one needs exactly one entry with `active: true`, and nothing here checks that.

**`state_changes` can come out empty.** With no new tabs, the comprehension yields `[]`. The array takes 1 to 200 items, and having nothing to report is expressed by leaving the field out. The helper also ignores downloads that started, completed, failed or were cancelled, which belong in this array.

**`tab_opened` has an extra field.** Besides `type`, it carries only `tab_id`; `title` and `url` belong on the matching `tabs` entry, which must include that same `tab_id`. Emit it only for tabs still open when the call ends.

**The block is attached to failures.** `browser_state` is allowed only on a non-error result, once per `tool_result` at most. A tab opened during a failed call never gets a deferred `tab_opened`; it just shows up in the next result's `tabs`.

The model never sees these raw fields, because the server renders the model-visible text from them.